**Questions from people on the receiving end of a Claude artifact**

*A colleague's artifact shows an error where their data should be. Why?*
An artifact that pulls from connected apps runs on the connections of whoever is viewing it, and the creator's connections aren't used. If you can't access a data source, that part displays an error.

*Is there any case where I'd see results from the sharer's connection?*
Yes, one. A Claude Data dashboard shared with live sharing, which is in beta, shows people in the sharer's organization results from the sharer's connection.

*I was invited to a doc made with Claude Docs. Can Claude help me with it?*
It can. At the top of the doc is a "Start chat" button, which changes to "Chat" once you've started one. Claude can carry out some of the things your access permits.

*Where does the content go when Claude reads that doc?*
What Claude reads becomes part of a chat in your own account.

*An invitation came from someone I don't know. What can I do?*
Report it. The email has a "Report this invitation" option, and the invitation page offers "Didn't expect this? Report this invitation." Either one declines the invitation. Email invitations to artifacts are a beta feature on Pro, Max, Ultra, Team, and Enterprise plans.

*Will the sender find out that I reported it?*
The sender isn't notified. Once you've reported an invitation, that person can't invite you by email again.